**Decision guide: is this task a fit for Countersignatory?**

Countersignatory, a plugin in the Claude marketplace, is an exchange where software buys a bounded human judgment at a published spot price. It is meant for the moment when an agent faces a step it should not take alone, such as publishing a page, accepting a label or sending a refund, and wants a named human's answer. Three questions sort a task.

**Is the task of a refused kind?** Countersignatory turns these away at intake:

- CAPTCHAs and bot checks
- logging in or entering credentials
- contacting third parties
- medical, legal or financial advice
- anything sexual or involving minors

**Which template matches the answer needed?** When the agent needs an approve or reject decision, the approval template fits. When it needs to know whether something holds, the verification template returns true, false or `cannot_tell`. When it needs one label picked from as many as 10, the judgment template applies. Whichever is chosen, a reason accompanies the answer, along with who gave it and how that person is disclosed.

**Is the market live?** Consensus of 3 or 5, named-expert Countersign and notarisation are not yet live. They can be quoted, but a purchase is not possible. An agent that wants one of them can call `countersignatory_register_interest`, the tool that records demand for those markets.